Probabilities of 20% bear, 60% base and 20% bull are the sample figures in a table that values a company under three scenarios and then states a probability-weighted expected value. Besides its probability, every scenario row carries a compound annual revenue growth rate, an EBITDA margin, a discounted cash flow value, a comps multiple and a weighted average. The table is the "VALUATION BY SCENARIO" template in Step 5 of Task 3 of the initiating-coverage skill, published in Anthropic's anthropics/financial-services repository.